**Quick way to see how an MCP tool holds up under concurrent calls?**

Use the **Load test** button in the MCP Inspector web client. In the Tools tab, select the tool and you'll see **Load test** beside **Execute Tool**. It opens a panel that calls the tool repeatedly and concurrently. You can also paste a scenario into the panel and have that run instead.

The calls go over that tab's connection to the server. When the run finishes, the panel shows a summary of latency and error rate. The Tools tab itself is shown when the connected server has the `tools` capability.